Error-free requests in a platform's zero data retention (ZDR) workspace don't prove that a marked end customer has ZDR, because the workspace might serve them even when Anthropic declined or withdrew it. Two signals tell the platform to stop ZDR. One is an instruction from Anthropic, which matters because some refusals never appear in the status. The other is a scheduled check of the status that ZDR shares with Enterprise Frontier Safeguards (EFS), found in `programs.efs.status`.